Printing an agent's replies and then stopping when a Claude Managed Agents session (beta) goes idle or terminates comes down to branching on each event's type. In a shell loop using Anthropic's `ant` CLI (2.14.1 or later, plus `jq`), replies arrive as `agent.message` events, and the two stop signals are `session.status_idle` and `session.status_terminated`. Below, `$stream` is a file descriptor holding `ant beta:sessions:events stream` output, shaped by `--transform '{type,text:content.#(type=="text").text,err:error.message}' --format jsonl`. A shell `case` does the branching.

```sh
while IFS= read -r -u "$stream" event; do
  case $(jq -r .type <<<"$event") in
    agent.message) jq -r '.text // empty' <<<"$event" ;;
    session.status_idle|session.status_terminated) break ;;
  esac
done
```